**Back in mid-2024, where could someone just try Claude out? I thought the answer was the API Quickstart and Workbench.**

A reference answer in the evaluation set of the Claude Cookbook guide "Retrieval augmented generation" (July 2, 2024) named two other places: users could experiment with Claude through claude.ai and through Anthropic's web Console.

Your guess matches what the guide's retrieval augmented generation system produced in a recorded run, where it answered with the API Quickstart and Workbench. The judge, Claude 3.5 Sonnet, marked that response incorrect because it missed both methods in the reference and supplied substantively different ones. The expected pair, as of that guide's publication, was claude.ai and the web Console.